**Mid-conversation tool changes (beta)**

Mid-conversation tool changes is a beta feature of the Claude API that lets an application add and remove tools between turns while the cached prompt prefix survives. Without it, changing the tool set by editing `tools` invalidates the entire prompt cache. The feature needs a beta header, either `inline-tools-2026-09-15` or `mid-conversation-tool-changes-2026-07-01`, and a supported model such as Claude Opus 5.6 or Claude Sonnet 5.6. Claude Sonnet 5 does not support it.